Claude Code's `Managed settings contain invalid entries` block, printed on stderr in a `-p` run, lists each unloadable managed settings entry on its own line. A line names the managed source, the field when there is one, and the problem, such as an unknown hook `type` or a hook declared outside the `hooks` key:

```text
Managed settings contain invalid entries, including PreToolUse/PermissionRequest hooks that are NOT loaded; fix or remove each entry:
  <source> (<field>): <message>
```

Before v2.1.300, a `-p` run listed this case under `Managed settings failed to load; policies from the failed source are NOT in effect:`.